An operations manager at a consulting firm keeps an inventory of the add-ons that staff use with Claude. An analyst has asked for one that researches charities and grantmakers, and the manager needs the exact names of the functions it supplies before filling in the record.

The add-on is Candid, a plugin in the Claude marketplace for researching nonprofits and funders using Candid's data. Its listing at claude.com/marketplace/plugins/candid has a "Tools" heading with six entries:

- `knowledge_resources`
- `identify_mentioned_organizations`
- `search_organizations`
- `taxonomy_terms`
- `identify_locations`
- `current_date`

The manager records a count of six and copies each identifier as written, in lowercase with underscores. Three of the names are easy to confuse, so she checks them twice: `identify_mentioned_organizations` and `search_organizations` both end in "organizations", while `identify_mentioned_organizations` and `identify_locations` both begin with "identify".